**Q: I just joined an asset manager and keep hearing that compliance teams use Claude. What kind of work do they actually give it?**

Anthropic's guide "The AI investment firm" lists five jobs for middle-office compliance teams at investment firms. They work with Claude to prepare alert queues, to review expert-call transcripts, to answer policy questions, to run a first pass on marketing materials, and to track regulatory change. The alert queues come from surveillance systems that flag trades and messages that might break a rule. The guide groups compliance and legal together as a middle-office function, and in its alert and transcript workflows a compliance officer reviews what Claude produces.